Five jobs are split across five skills in one Claude marketplace plugin for legal work. Sorting work into cases belongs to case-organization, examining a contract to contract-review, and writing agreements to document-drafting. Setup after connecting is handled by get-started, while questions about the law go to legal-research. All five skills ship in the AI Lawyer plugin.